The owner of a food-truck ordering assistant on the Claude API asks for one specific edit: call the side dish "fries" and never "chips". The developer running the improvement loop expects the edit to shift the eval score by less than its noise floor, the amount it moves by chance.

In eval hill-climbing, where each round changes the app and reruns a fixed eval, a round goes only to a change the eval can see. That test covers proposals from the analyzer subagent, which reads training-case transcripts, and equally changes written directly by hand. A small idea of the developer's own would be skipped. A fix the user asked for by name is the exception and still gets its round. The developer runs it and says in that round's status message that the result is expected to land inside the noise floor.